**Not ready to accept today?**

A Claude Platform administrator who reaches the terms and doesn't want to accept them yet can leave without discarding the use marked for each organization, and the company may accept at a later date. One limit applies: leaving this way creates no new organization. In the Verification Portal's setup for Enterprise Frontier Safeguards (EFS), currently in beta, the button for this exit is **Finish without terms**, or **Cancel** if the first one isn't displayed.